A real-estate listings agent geocodes addresses with a map service. Calls that send the key in a header succeed, but one endpoint that expects the key inside the URL path always fails, and so does a call to a second host.

Both failures follow from how Claude Managed Agents handles an `environment_variable` vault credential. The credential is keyed by `secret_name`, the environment variable's name. Inside the sandbox that variable holds only an opaque placeholder, and the real secret is substituted at egress, after the request leaves the sandbox. Substitution happens only on requests to the credential's allowed hosts, and only in request headers and body. A secret in the URL path is never substituted, so that endpoint should be replaced with header-based auth. Allow the second host only if it's trusted: responses reach the sandbox unredacted, so a service that echoes headers can reveal the secret.